# Troubleshooting a Cowork daily briefing

These entries cover briefings built in Cowork, the workspace in Claude that reaches tools such as Slack and Notion through connectors.

**The briefing is taking longer than expected.** Look at the progress panel. It shows in real time which connectors Cowork is querying, so you can identify the platform that is the bottleneck.

**You want dashboard metrics in the briefing.** Dashboard access comes from Claude in Chrome, so confirm that you installed it and added it as a connector. When it is connected, Claude opens the dashboard in a new browser tab and reads it directly. The metrics and context it finds there are pulled in alongside your Slack and Notion data.

**The first result needs changes.** Stay in the same conversation and send a follow-up prompt. Your first briefing request already established the context, and follow-ups can refine the result without re-querying everything.

**Your laptop will be closed when a scheduled briefing is due.** A scheduled briefing runs remotely by default, on Anthropic's servers, in what Cowork calls a remote session. It is therefore ready even while the laptop is shut, and it follows you across desktop, web and mobile. Check whether remote sessions are available for your plan.